**What a line in `revoked.txt` does**

`revoked.txt` lists the `host:port` destinations taken away from an agent profile in the openshell-policy reference (anthropics/claude-quickstarts). It exists because the ledger of the `agentpolicy` tool retains every grant that was ever approved. Promote, the step that turns what sessions used into a diff of `policy.yaml`, would otherwise suggest a deleted rule again on its next run. Once a destination is listed, promote passes over all grants that reach it, whatever name or spelling the rule has, and an agent's proposal for that destination is held for a person instead of being approved. Removing the line restores the destination.